**Q: Can I pick which model handles web search in Claude Code?**

You can, starting with Claude Code 2.1.349. That release added an environment variable for the purpose:

```
CLAUDE_CODE_WEB_SEARCH_MODEL
```

The variable chooses the model for two related jobs: running the web searches and summarizing the results that come back. One setting covers both steps, so the model named in `CLAUDE_CODE_WEB_SEARCH_MODEL` is the one that performs a search and also the one that writes the summary of what the search found.